**Which permission covers browsing on-demand video channels in Zoom Events?**

Look at `zoom_events_vod_channels:read` or its admin counterpart `zoom_events_vod_channels:read:admin`. VOD stands for video on demand, and both classic OAuth scopes carry the description "View on-demand video channels". According to the classic scopes reference in the Zoom plugin (anthropics/knowledge-work-plugins), each is associated with three APIs. List channels returns the channels, Get VOD channel details covers a single channel, and List VOD channel videos covers the videos in a channel. The API lists for the two scopes are identical.